Augment Code, which builds AI-powered software development tools with Claude on Google Cloud, accelerated developer onboarding from weeks to 1-2 days, according to Anthropic's case study on the company. Guy Gur-Ari, Chief Scientist at Augment, described the change this way: "Tasks that would take weeks for a developer to learn can now be completed in a day or two."